**Advice column: "Is my untrusted workload isolated enough?" (Claude Managed Agents, beta)**

*My internal reporting agent and my web-reading agent run in one session with a budget, and our organization has IP allowlisting on. Is that separation?*

None of those measures separates the two workloads.

Start with the budget. It caps spend at public list prices and does nothing to restrict the agent's actions before the cap. Even at the cap, where the session and every thread pause, requests in progress can complete and their tool calls still run, so spend can go over.

IP allowlisting (beta) covers your requests and not the agents. A cloud-environment session has no address to add, even one started by a scheduled deployment, so you still have to limit its network. The allowlist will not contain an agent that holds a Claude API key or Claude API access token, so keep both away from the agent, even in a vault.

A multiagent session helps only partly. In the lead/fetcher/writer split, the lead is the agent that the session runs, and it names the others in the `predefined_agents` list of its `subagents` (`predefinedAgents` in Java and PHP; `PredefinedAgents` and `Subagents` in C# and Go). All three still share the sandbox, the files and the vault credentials. For a stronger split, run two sessions with separate environments and vaults, and let your application carry only fixed fields, such as an order ID.

Workloads with different trust levels belong in separate workspaces, each limited to one, because access to several lets a workload act in any of them. Prefer a Workload Identity Federation rule enabled only in that workspace, and otherwise use an API key scoped to it.